A data engineer supporting a finance team counts the lookups needed for one company profile and finds more than the written plan lists. She wants to know whether that breaks a rule. It does not under the tear-sheet skill in the S&P Global plugin, part of anthropics/financial-services on GitHub. The skill has a reference file for each of its four audiences, and every such file includes a query plan of 4-6 data retrieval steps.

The skill calls these plans "starting points, not rigid constraints" and tells Claude to prioritize data completeness over minimizing calls. Claude executes the plan as written, using whichever S&P Global tools match the data needed, and makes further attempts with alternative tools or narrower queries when a call returns incomplete results. Extra calls made to fill a gap are consistent with the skill's query strategy.